A developer building a game asset pipeline assumes that each tool call can be answered exactly once. His lighting bake takes minutes, so he sees only one option: hold the answer until the bake ends and leave the artist's conversation stalled.

His assumption describes an ordinary tool call on the Claude Messages API, which gets one result and stops the conversation until that result arrives. Async tools change the count. An async call receives more than one result, which is what lets the conversation continue while the tool runs.

For the bake, the application first sends a `tool_result` block with `status: "running"`, which leaves the call open. Claude and the artist carry on talking. Later the application sends a second `tool_result` block for the same call with the bake's outcome, and that final result ends the call.